A designer working on a language-school app dislikes the idea of stock meeting screens and proposes redrawing every one of them. The iOS developer on the project asks whether that work is justified.

On this question the Zoom plugin's Meeting SDK iOS Guide gives a condition: "Move to custom UI only where UX requires it." Zoom's iOS Meeting SDK offers two interface tracks, a default UI and a custom UI, and the guide covers both. Its advice treats the default UI as the starting point, since its first recommended step is a stable join path on that interface. Custom UI comes third in its list, after host-start and advanced features.

The pair can therefore go through the designer's proposals and keep those where the user experience needs something the default UI does not give. Everywhere else, the guide's advice is to stay with the default.